The Claude API message "Unexpected value(s) ... for the `anthropic-beta` header" covers two separate problems with the header that enables experimental (beta) features. One is an invalid name, such as a misspelling. The other is a valid name for a beta to which the calling organization has no access. Both arrive as a `400` error, so seeing this message is not proof of a typo. Compare the name with the one in the feature's documentation first; if they match exactly, organization access is the remaining cause.